The customize skill in Anthropic's legal-clinic plugin (anthropics/claude-for-legal) has Claude explain downstream effects before saving a change, and one of its examples is adding a new practice area. According to the skill, `/client-intake` will then route matters of that type through the new template. `/draft`, `/memo` and `/client-letter` will use the practice-area prompts, and `/research-start` will add the corresponding Westlaw search terms.